**New to this: what do I do with the ID that comes back from an upload?**

*I uploaded a product photo to our self-hosted Claude Managed Agents server through the Files API.*

The ID stands in for the photo from now on. Refer to it in an `image` block of any message, or in a `document` block when the upload is a document. Whenever a message uses the file that way, your server puts the file into the session's model requests.

One upload is enough: the same ID works in later messages and in other sessions, so the photo never has to be sent again. The Files API is in preview on self-hosted servers, and requests that upload or use a file must include the `self-hosted-files-2026-12-09` beta, or the server returns a `400` error.